Prefer describing what you want done to your Claude API resources over typing commands yourself? Install the `ant` CLI, Claude Platform's command-line tool, and authenticate it. With both steps finished, you can state a task in plain words, such as uploading a folder of PDFs to the Files API, and have the `ant` commands run on your behalf. The tool that takes such requests and runs the CLI for you is Claude Code.